**Choose file… in the import wizard**

**Choose file…** is the option in the import wizard of Claude Desktop on third-party (3P) for importing a claude.ai export from `.zip` files. Use each `.zip` file exactly as you downloaded it, without renaming it or compressing it again. Windows adds a path condition: each file's full path should stay under 260 characters. Moving the file to your Downloads folder is one way to meet that.